Two products at one mapping company use agents. The first summarizes public trail reports, and its team has no wish to run servers. The second processes elevation data on machines the company already operates. Their shared lead asks which single setting separates the two.

In Claude Managed Agents it is `config.type` on the environment, the reusable configuration a session runs against. That value decides where tools execute.

With `type: "cloud"`, tools run in containers in Anthropic's infrastructure, and Anthropic handles scaling, container lifecycle and work orchestration. That suits the trail-report product.

With `config: {type: "self_hosted"}`, tool execution runs in the company's own infrastructure, in a container it controls. That suits the elevation work. The second team should not assume everything else carries over: mounting of `file` and `github_repository` resources, and memory stores, behave differently in a self-hosted environment.